# Reading, but not deleting, local Cowork sessions

Kwame is a developer supporting the admins of a Claude Enterprise organization where Chat and Cowork are separate options. He is asked to write a script with two steps: fetch the conversations that analysts ran in Cowork on their own laptops, then remove them afterward.

Only the first step can be built today. For local sessions, where Claude's work runs on the user's computer, Cowork stores conversation history on that computer. Claude Enterprise admins can retrieve this content through the Compliance API, so the fetch step has a supported route. Deletion endpoints for local sessions aren't available yet, and admins cannot centrally manage or delete this data. Kwame should scope the script to retrieval through the Compliance API and tell the admins that the removal step has no endpoint to call.